**A metadata address still answers after I enabled my cloud's control. Did the block fail?**

*These are self-hosted Claude Code runners behind the Agent Proxy. I assumed the egress check script would settle the question.*

An answer alone doesn't tell you. The egress check script tests example cloud metadata addresses, but under a cloud control an address can still respond. What matters is whether credentials come out of it.

Test that directly. Request credentials the way your cloud's own documentation describes, and check that the response holds no credentials and no token. While you're there, also confirm that the VM's user data doesn't contain a secret. The self-hosted Agent Proxy is in public beta.